`claude_code_user`, `developer` and `billing` are Claude Console organization roles that each add one permission on top of playground access. The first adds Claude Code, the second adds managing API keys, and the third adds managing billing details. The `user` role has the playground alone. The `admin` role can do everything the other four can do and can also manage users. These five roles apply to Claude Console organizations on Claude Platform; Claude Enterprise organizations have a different set.